**Designing a table for an agent's change history**

Ingrid is loading a research agent's note history into a reporting database and needs to know which columns to create.

The beta List Memory Versions endpoint for Managed Agents memory stores on Amazon Bedrock returns objects with `type: "memory_version"`, each recording one change. The identifying fields are `id` (`memver_...`), `memory_id` (`mem_...`, the memory it belongs to) and `memory_store_id` (`memstore_...`). The change is described by `created_at` (when it was written), `created_by` (who made it) and `operation` (`created`, `modified` or `deleted`). The memory's state appears in `path`, `content`, `content_sha256` and `content_size_bytes`. Redaction is tracked in `redacted_at` and `redacted_by`. Those last six fields can each be `null`, so Ingrid makes their columns nullable. The `created_by` value is an object whose fields depend on the kind of actor.